What AI is capable of and where its limits lie is the subject named in one lesson title of "AI Fluency for pK–12 Educators", a 10-lesson course on Claude Academy. That lesson, "AI capabilities and limitations", comes right after "Explore!" and ahead of "Creating high quality AI outputs". A teacher scanning the outline for it should look under the heading "How AI works", where it is the only lesson listed.